**How to supply the inputs for a quarterly estimate in tax-season-organizer**

The quarterly path of tax-season-organizer, a skill in Anthropic's Small Business plugin, estimates a US business's federal tax payment as prep material for its accountant. These steps cover what the owner provides before the tax math begins.

**Step 1: Provide the Profit & Loss (P&L) report.** With a ledger connected, the skill pulls the report itself. MYOB, NetSuite, QuickBooks, Xero and Zoho Books are all supported and treated as peers. The report runs from January 1 of the current year through the last day of the most recently completed quarter. Three figures are captured: gross revenue, total expenses, and net ordinary income, which is revenue minus expenses. Without a connected ledger, upload the P&L as a CSV file or paste the key numbers when asked.

**Step 2: Report what has been paid.** Before any calculation, the skill has Claude ask, "How much have you already paid in estimated taxes so far this year?" An owner who doesn't know can still proceed. Claude then calculates the total liability, and the owner subtracts the payments or checks with the accountant.

**Step 3: Say whether the business is seasonal.** The estimate is built on projected full-year net profit, not on the year-to-date (YTD) amount, using `annualized net = YTD net ÷ months elapsed × 12`. For a seasonal business, the skill directs Claude to ask the owner instead of straight-lining the number.

**Step 4: Check the labels.** The YTD and annualized figures should both appear, each labeled. Every amount in the output should be stated in the business's currency code.